A missing Cowork tab on the Claude home page does not block anyone from getting started with Claude Cowork. After signing in to claude.ai or the Claude desktop app, a person who sees the tab should select it, and a person who doesn't should simply begin a new conversation. For work that touches files stored on the person's own computer, the desktop app is the place to sign in.